The Model Context Protocol (MCP) Transports Working Group lists the SDK WG among its related groups. The link between them is that official MCP SDKs implement transport changes. The two groups coordinate on three things: feasibility, reference implementations and rollout sequencing. SDK APIs and implementation details unrelated to transports remain outside the Transports group's scope.